**The workspace ID in our config file stopped resolving in the Claude Tag API. How do I get the right one?**

Find the workspace in your list of workspaces and use the ID shown there. For a channel, look it up by Slack's own IDs. In the Claude Tag API (beta, Claude Enterprise organizations only), a stored channel or workspace ID returns `404` when the channel or workspace was removed or got another ID, so a saved value can go stale.

Don't overwrite or discard the config value if the list request fails too. In that situation the stored ID might still be valid, and the real problem lies elsewhere. Keep the ID, fix the error on the workspace listing, and then check again.